**MCP servers, connectors and tools**

An MCP server is a program that supplies Claude with tools it can call. Developers think of it as a server, but the people who use Claude meet the same thing under another name: to them it is a connector.

A tool is a function that the server offers to Claude. The server attaches a written `description` to each tool, and Claude reads that text to decide when a call is appropriate. In Anthropic's quickstart "Build your first MCP server for Claude", the one tool is `roll_dice`, and its description reads "Roll `count` dice with `sides` sides each. Returns each roll and the total." That sentence states both what the function does and what comes back from it.

With the MCP TypeScript SDK, which can be used from plain JavaScript, the part of the program that speaks the MCP protocol is an `McpServer` object:

```js
import { McpServer } from '@modelcontextprotocol/sdk/server/mcp.js';

const server = new McpServer({ name: 'quickstart-server', version: '1.0.0' });
```

The two constructor fields identify the server. A client such as Claude sees the `name` and the `version` when it connects, so this server presents itself as `quickstart-server`, version `1.0.0`.

A dice roller running on one laptop is a starting point. Once a server like this works, a developer can take it in three directions: extend it into the tools of their own product, wrap it in a plugin, or host it so that people on claude.ai can use it.